**Incident's over. To undo a temporary spend cap raise in Claude Enterprise, I always just delete the limit I created, right?**

Not always. The right rollback in the Spend Limits API depends on what the member had before you raised the cap. If they already had a per-user override, meaning a cap written specifically for them, restore the value you recorded before the raise with `POST /v1/organizations/spend_limits`. If they had no override of their own, remove the temporary one:

```
DELETE /v1/organizations/spend_limits/{spend_limit_id}
```

Deleting sends the member back to their inherited group, seat-tier, or organization default, so it wouldn't bring back an earlier personal cap. Either call needs an Enterprise Admin API key with `write:spend_limits`. Trigger the rollback when your incident system marks the incident closed.